# Pinned and unpinned agents when workspace settings change

Which geography serves a model request in Claude Managed Agents depends on whether the agent has a pin. The pin is the `inference_geo` setting, and it takes one of two values, `"us"` or `"global"`. It lives within the agent's `model` object:

```json
{
  "name": "report-writer",
  "model": {"id": "claude-opus-5-6", "inference_geo": "us"}
}
```

Developers who know the Messages API will remember `inference_geo` as a top-level request parameter. That placement does not carry over, because Managed Agents always nests it under `model`. Pinning also depends on the model: if the model doesn't support geographic inference pinning, setting the field returns a 400.

Two workspace settings interact with the pin, and they matter to different agents.

**The default inference geo** governs agents with no pin. It is read per request, at serving time, and is not captured when the agent or session is created. If an administrator changes the default on Tuesday afternoon, an unpinned session that began on Tuesday morning sends its later model requests according to the new default.

**The allowlist, `allowed_inference_geos`,** constrains pins. Suppose `report-writer` was saved while `"us"` was allowed, and the list later drops `"us"`. The earlier approval counts for nothing, since pins are never grandfathered; workspaces rely on them for compliance. Attempts to create sessions from `report-writer` fail, and sessions already running from it refuse to take further turns.

An unpinned agent thus tracks the workspace default as it moves, while a pinned agent holds its geography and stops working if that geography becomes disallowed.